The Financial Data Analyst is a project in Claude Quickstarts, the collection of Claude API starter projects in the GitHub repository anthropics/claude-quickstarts. Powered by Claude, it demonstrates how to combine Claude's capabilities with interactive data visualization so that financial data can be analyzed via chat. Like the other quickstarts, it is intended as a foundation to build upon and customize.